On a storytelling game's server, Claude's narration sometimes stops mid-sentence when the connection drops, and nothing resumes it. The Python backend streams each turn through the SDK helper for message threads, a beta Messages API feature where the server holds the conversation briefly and later requests carry only new messages. The developer assumed the helper would recover, since it does replay the conversation once on errors such as `thread_not_found`. A dropped stream is different: the helper does not retry it, and recovery is the application's job. To re-send the interrupted turn, the code calls the helper's send method with no messages:

```python
reply = thread.send()
```

Here `thread` is the object returned by `client.beta.messages.thread(...)` in Python `anthropic` 2.2.0 or later. The same rule holds for the helper in TypeScript, C#, Go, Java, PHP and Ruby.